**Is there a way to run the Claude Code GitHub Action with no long-lived key stored in GitHub at all? I already supply my own `github_token`, if that matters.**

Yes, through workload identity federation. With this method the Claude Code GitHub Action trades the workflow's GitHub OpenID Connect (OIDC) token for Claude API access, going through a service account in the Claude Console, so no long-lived secret has to be stored. The workflow has to be granted the `id-token: write` permission, because the action needs it for the federation exchange. Passing your own `github_token` doesn't remove that requirement. The federation inputs include `anthropic_federation_rule_id` and `anthropic_organization_id`, and there is Console-side configuration to complete as well.